The EasyPost plugin for Claude has tools beyond those for shipments, pickups, claims, addresses and tracking. Its Claude marketplace listing also names `carrier_metadata`, `list_carrier_accounts`, `list_payment_methods`, `list_luma_rulesets`, `create_report` and `create_scan_form`. Three of these six are list tools and two are create tools. The plugin works with the EasyPost account that the user connects to Claude.